**What do non-promptable Claude offerings look like in practice?**

*I'm new to this and the definition is abstract for me. Could someone give concrete products?*

A non-promptable offering reliably limits the instructions Claude gets, the output your customers get, or both. Here is one example of each:

* **Meeting recap, instructions limited:** you write the instructions, and people receive a summary.
* **Shopping assistant, output limited:** people ask in their own words, but all they get back is your listings.
* **Fraud check, both limited:** people make a purchase and see "approved" or "declined."

The shopping assistant shows that free-text input alone doesn't make an offering promptable. Compare a coding assistant, where people ask for anything and get the code Claude writes. Nothing is limited there, so it is promptable.